# Worked Example: Reviewing One Conversation with the Zoom Revenue Accelerator API

Suppose a developer is building a review screen that shows a single Revenue Accelerator conversation along with its analysis and comments. The paths for the job come from `revenue-accelerator.md` in the Zoom plugin for Claude, whose methods and paths are generated from the official Zoom API Hub `paths` object. That file is intended for endpoint discovery and inventory. The rest-api skill's `../examples/` folder serves a different purpose: it shows orchestration patterns and is not the canonical source of path names.

First, the screen lists conversations (`listAllConversations`) and opens one of them (`getConversationDetail`):

```text
GET /zra/conversations
GET /zra/conversations/{conversationId}
```

Next come three reads that return data about the chosen conversation:

```text
GET /zra/conversations/{conversationId}/content_analysis
GET /zra/conversations/{conversationId}/interactions
GET /zra/conversations/{conversationId}/scorecards
```

Their operation IDs, in the same order, are `getConversationContentAnalysisById`, `getConversationInteraction` and `getConversationScorecardsById`.

For the comment panel, existing comments are read and new ones are added on the same path:

```text
GET  /zra/conversations/{conversationId}/comments
POST /zra/conversations/{conversationId}/comments
```

A reviewer who wants to change or remove one comment needs the longer path, which adds the comment's ID. PATCH edits the comment and DELETE removes it:

```text
PATCH  /zra/conversations/{conversationId}/comments/{commentId}
DELETE /zra/conversations/{conversationId}/comments/{commentId}
```

Finally, a button that deletes the whole conversation by its ID calls `deleteConversationById`:

```text
DELETE /zra/conversations/{conversationId}
```

The two DELETE calls have different targets. The one ending in `{commentId}` deletes a comment, while the one ending in `{conversationId}` deletes the conversation.